A freelance developer, Amara, has a client's event-booking site receiving a short code from Zoom after each user clicks "Allow", and she needs to turn that code into something that can call the API. In Zoom User Authorization OAuth, as the Zoom plugin's OAuth guide shows it, the app trades this authorization code for tokens with a POST to `https://zoom.us/oauth/token`. The body is form-encoded and carries `grant_type=authorization_code`, `code` and `redirect_uri`. The app identifies itself with a Basic header holding base64 of `CLIENT_ID:CLIENT_SECRET`.

```javascript
const axios = require('axios');
const qs = require('query-string');

const response = await axios.post(
  'https://zoom.us/oauth/token',
  qs.stringify({
    grant_type: 'authorization_code',
    code: code,
    redirect_uri: process.env.ZOOM_REDIRECT_URL
  }),
  {
    headers: {
      'Authorization': `Basic ${Buffer.from(
        `${process.env.ZOOM_CLIENT_ID}:${process.env.ZOOM_CLIENT_SECRET}`
      ).toString('base64')}`,
      'Content-Type': 'application/x-www-form-urlencoded'
    }
  }
);
```

The `code` value comes from the query string of her callback route.